A passed daily check on a customer-owned bucket has a known limit in Enterprise Frontier Safeguards (EFS), which is in beta. Anthropic runs this check once a day on buckets that a workspace uses or that show as **Draining** (used before, unused now). The check can pass at the same time that the bucket's IAM roles for Transcripts and Safety Cases fail, so a pass shouldn't be read as proof that every part of the setup works.